Priya maintains the proxy that her logistics company runs between its engineers and the model provider. It was first written for internal services, and it copies only a short list of approved headers and body fields onto each outgoing request. Now the engineers want to use Claude Code through it.

A proxy in this position is what Claude Code calls an LLM gateway. Claude Code sends certain headers and fields in its requests that the gateway must forward, so a short list built for other services cannot be assumed to cover them. Priya should open Claude Code's gateway compatibility guide, which describes what Claude Code sends and which headers and fields must be passed on, and bring her proxy's list in line with it. Afterward she can send any prompt in Claude Code through the gateway. A normal response with no error confirms that the connection works.